`server_tool_use`, found in the `usage` of a Claude Managed Agents (beta) session, counts server-executed tool requests for pricing purposes.

```json
{
  "server_tool_use": {
    "web_search_requests": 3,
    "web_fetch_requests": 0
  }
}
```

Here three web searches were made, and each one is priced into the session's list cost, its consumption at public list rates. The `0` beside `web_fetch_requests` is what that field always reads: web fetch has no per-request charge and isn't metered, so the field is no count of fetches.